Returning several selected values to an MCP (Model Context Protocol) server requires a result that can hold a list. Before proposal SEP-1330 (created 2025-08-11), an elicitation answer could contain only primitive types. The proposal added `string[]` next to `string`, `number` and `boolean` in the optional content map:

```typescript
content?: { [key: string]: string | number | boolean | string[] };
```

The field belongs to the TypeScript interface `ElicitResult`, which also has `action: "accept" | "decline" | "cancel"`. Only `string[]` was new. SEP-1330 documents the accepted design and nothing after it, so consult the current specification for binding requirements.